**Annotated listing: registering an end customer for EFS with the Python SDK**

The listing below belongs to a platform offering Enterprise Frontier Safeguards (EFS, in beta) on Claude Models on Google Cloud (Google managed). It fits a new end customer who uses the platform's product and bucket; other situations are special cases with different onboarding.

```python
import anthropic

client = anthropic.Anthropic()                                   # (1)

profile = client.beta.user_profiles.create(
    name="Northwind Labs",
    policy_attestations={
        "efs_edc_20261119": {
            "type": "list",
            "eligibility_list_id": "elst_011CZkZEw1jJdr7oATSiWoB2",  # (2)
        },
    },
    workspace_id="wrkspc_01JwQvzr7rXLA5AGx3HKfFUJ",               # (3)
    betas=["platform-efs-attestation-2026-11-05"],
)

print(client.user_profiles.retrieve(profile.id).programs)        # (4)
```

1. The credential is not the admin sign-in from storage setup. Ahead of the first end customer, unset `ANTHROPIC_AUTH_TOKEN`, leave the `ant` CLI's admin profile, and sign in with the CLI to the default workspace or use another credential for onboarding calls.
2. This ID identifies Anthropic's eligibility list, which you download and match the end customer against before running the code. The attestation marks the new profile as eligible. For an end customer who isn't on the list, ask your Anthropic account team.
3. The workspace is your default one.
4. Creation goes through `client.beta` with the beta name, while retrieval uses `client.user_profiles`. Read `programs.efs.status` (`Programs.Efs.Status` in C# and Go). Only `active` allows requests. With `pending`, look again later; with `rejected`, the end customer can't use EFS.

Store the profile's ID, which starts with `uprof_`. The listing covers the middle of a four-part sequence: eligibility match, profile creation, status check, and finally a test request sent with that ID.